Anthropic's consolidation of the Claude brand gave one developer tool a new web address on January 12, 2026. Visitors to `console.anthropic.com` started being sent automatically to `platform.claude.com`, which kept saved bookmarks and existing links functional. The product that moved to `platform.claude.com` on that date was the Claude Console.